**Q: Which version of the Java SDK do I need for `claude-opus-5-6`? And I saw a stop reason about schema enforcement mentioned somewhere. Is that from the same release?**

Anthropic Java SDK 3.26.0, released on 2026-12-21, added the models `claude-opus-5-6` and `claude-sonnet-5-6`. The same release added the `schema_enforcement_failed` stop reason and thinking titles, the latter as a beta feature.

The stop reason reached one more place a day later. Version 3.27.0 (2026-12-22) added `schema_enforcement_failed` to the beta `stop_details` types. So 3.26.0 is where the two model names, the stop reason and thinking titles arrived, and you need 3.27.0 if your code reads that case from the beta stop details.